A hotel's concierge bot was written for Claude Opus 4.1. Every Messages API request still carries four opt-in flags that the original developer added, and nobody remembers which of them matter. These flags are beta headers, and Claude Opus 5.6 needs fewer of them.

For code coming from Claude Opus 4.1, three headers should be deleted outright:

- `interleaved-thinking-2025-05-14`
- `token-efficient-tools-2025-02-19`
- `output-128k-2025-02-19`

The fourth, `fine-grained-tool-streaming-2025-05-14`, is replaced by a setting on the tool itself. Put `eager_input_streaming: true` on each user-defined tool that needs fine-grained streaming. In the concierge bot, only the tool that drafts a guest's itinerary needs it, so that tool gets the setting and the room-lookup tool doesn't. Because this edits `tools`, apply it in new conversations. Applying it in a running conversation might require dropping the failing blocks.